`allowModsToOverrideDenyRules` does more than its name suggests. In Claude Code's `sec-default` mod, the security default for organizations, the option lets a person's installed plugins answer over deny rules and asks on `tool.check`. It also lifts, in full, the protection called "The model's call waits for its check". That protection keeps a person's mod, meaning a plugin with a hooks module, from carrying out the model's call before the permission check has allowed it.